A freelance backend developer, Tomasz, wrote an error handler that prints "check your JSON" whenever the server answers with status 400. A client complains that the message appears although the request body has not changed in weeks.

His code calls `POST /v1/environments`, the Claude API's beta Create Environment endpoint, which creates a new environment with a specified configuration. A 400 from this endpoint can carry one of two endpoint-specific codes, found in the response body under `error.details.error_code`:

- `claude_code_key_creator_not_member` (HTTP status 400)
- `organization_on_hold` (HTTP status 400)

Both share the same status, so the number alone cannot separate them from each other or from the general HTTP errors that any Claude API method can return. Tomasz rewrites the handler to read `error.details.error_code` and show its value to the client. He handles the endpoint's third code, `environment_create_disabled`, separately, since it comes with status 403.